# Escalation sheet: when an EFS bucket problem goes to the Anthropic account team

Enterprise Frontier Safeguards (EFS), a beta feature of Claude Platform, lets a workspace send its Sealed Safety Data to an Amazon S3 bucket that the customer owns. Some problems with that bucket call for a message to your Anthropic account team.

| Situation | When to make contact |
| --- | --- |
| Anthropic has been unable to write for more than about an hour | At once, and again when the bucket works |
| Any failure on Claude Platform on AWS | As soon as you notice it |
| Anthropic's access was removed, and CloudFormation built the IAM roles | At once |
| The Terraform folder is gone | At once |
| Your own tooling built the roles, and the file from the **Connect storage** dialog wasn't kept | Contact the team |
| A **Draining** storage destination can't be deleted | Before you remove Anthropic's access |

The second message in the first row matters because a repair isn't the last step. Anthropic then has to run a recovery, and success isn't guaranteed. On Claude Platform, whatever remains unrecovered about 72 hours after it was sent is deleted, and Claude Platform on AWS can allow less time. Requests survive a grace period of up to 24 hours, after which Anthropic might refuse them for the workspace.

CloudFormation users leave the stack alone: no deletion, no update, and no second stack for the bucket. Teams that still hold their files can restore the roles exactly as they were. With Terraform, rerun the apply command from the file's header in the original folder, using the same region and values. With your own tooling, re-create the same role names with the saved file's trust policies and permissions.

**Draining** marks a bucket that a workspace once used and none uses now. Only deleting the destination or selecting the bucket again ends it.